A team that no longer wants its Claude Managed Agents agent consulting an advisor model might erase the `advisor` setting from Terraform and apply. The Anthropic Terraform provider leaves the agent's existing value in place in that case, and it treats erased `subagents` or `workflows` settings likewise. To end the behavior on the beta `anthropic_beta_agent` resource, keep the setting within `multiagent_20261001` and put `disabled = {}` in it:

```hcl
multiagent = {
  multiagent_20261001 = {
    advisor = { disabled = {} }
  }
}
```